A solo developer of a chess-training website wants a script that charts his daily Claude Code activity. He searches his personal Claude Console account for a way to create an administrator key and finds none. A friend whose studio is on the claude.ai Team plan is stuck too.

Both want the Claude Code Analytics API, which is part of the Admin API, and different limits stop them. An individual Claude Console account can't create an Admin API key. Separately, the Admin API isn't available to organizations on the claude.ai Team plan.

The chess developer must first set up an organization on the Organization settings page in the Claude Console, at `platform.claude.com/settings/organization`. For the friend, the question is whether the company has a Claude Console organization: if it does, the Admin API can be used with that organization.